A support engineer investigates bug reports in stages: first find who else has hit an error, then check which fixes those people tried. His second step only makes sense if the agent remembers the first.

`ClaudeSDKClient` in the Python Claude Agent SDK maintains conversation history across multiple queries. That makes it the choice over the standalone `query()` function, which is stateless and forgets everything between calls. He opens one client and sends both questions through it, reading each reply with `receive_response()`:

```python
from claude_agent_sdk import ClaudeAgentOptions, ClaudeSDKClient

messages = []
async with ClaudeSDKClient(
    options=ClaudeAgentOptions(model="claude-opus-5-5", allowed_tools=["WebSearch"], setting_sources=[])
) as agent:
    await agent.query("Find reports of printers dropping offline after a router restart.")
    async for msg in agent.receive_response():
        messages.append(msg)
    await agent.query("Based on those reports, which fixes were tried?")
    async for msg in agent.receive_response():
        messages.append(msg)
```

The second question can say "those reports" because the first exchange is still part of the conversation.